# MCP Transports working group

The Transports working group of the Model Context Protocol (MCP) focuses on evolving transport bindings and transport-adjacent protocol architecture. Kurtis Van Gent (GitHub `kurtisvg`) and Shaun Smith (`evalstate`) lead it. Its Discord channel is `#transports-wg`, and, like every MCP working group, it has a charter covering scope, leads, and operations.